The tax-season-organizer skill, part of Anthropic's small-business plugin in the GitHub repository anthropics/knowledge-work-plugins, gives Claude a firm rule for a quarterly estimated tax payment whose due date has passed with nothing paid against it. Claude is told never to fold that missed quarter silently into the remaining quarters and instead to say out loud that it was missed. The skill's stated reason is that a late payment accrues interest and penalty from its own due date, not from the next one.